Prototyping and deploying new application templates in response to user demand is a major competitive advantage for Hostinger, in the view of Head of Product Dainius Kavoliunas. He said the team can work this way because Claude is capable of understanding complex instructions with multiple steps. By his account, integrating Anthropic's Claude significantly sped up the feature development cycle of the company's AI website and app builder, Hostinger Horizons.